**Are new versions checked more loosely than new plugins?**

*The plugin is already accepted, so I assumed version uploads skip most checks. I'm writing the error handler now.*

The same upload requirements apply to creating a plugin and creating a version in the Claude Enterprise Plugins API. Breaking one normally returns `400` and stores no plugin or version. That response has no `error_code` to branch on, so log its `message`, which says what is wrong but might not list every problem.

Handle oversized requests separately: a body larger than 200 MB returns `413` with the error type `request_too_large`. Keep the failure path even if you lint the package locally, because the server makes other checks and can refuse an upload that follows every listed rule.